To get a webhook signing secret encrypted with its own key, a Claude Platform organization needs its Default Workspace to use a key. Meeting that condition also brings the endpoint's name and description under the key. Event types, the URL, and any further fields remain with Anthropic's key regardless. These are the customer-managed encryption key (CMEK) rules for organization webhooks, a beta feature.